Lower effort or a smaller model might make a Claude application quicker while losing some eval score. A developer who wants to weigh that trade personally can have those changes kept, each shown with both score and time beside the current setup, and then decide which to apply. The setting that does this in the `/claude-api latency-optimize` workflow is "Allow a quality drop".